Lena is building two tools for a history department. One takes a long archival transcript and answers a single standalone question per request. The other is a tutoring chat where a student goes back and forth about the same transcript for many messages. She assumes that each tool needs its own trick to avoid reprocessing the text.

One feature covers both: prompt caching in the Claude API, which stores prompt context for reuse, works in a single turn and across a multi-turn conversation. For the standalone tool, she adds `"cache_control": {"type": "ephemeral"}` to the transcript's content block, and repeated requests with that same block read from the cache. For the chat, she adds cache breakpoints (the `cache_control` markers) incrementally as the conversation progresses. The Claude Cookbook's prompt caching tutorial, published August 14, 2024 with `claude-sonnet-4-5` in its code, demonstrates both patterns in Python.